Six findings came back when Kwame, a team lead, ran `/code-review` in Claude Code on an invoicing change. The command reviews a change without the session's history and reports problems. His first impulse was to reply "fix all of these."

A better approach is to sort each finding into one of three piles:

1. **Fix now.** The problem is real, it matters, and it must be fixed. A skipped test on invoice totals went here.
2. **Ask why.** He can't quite verify the finding, or it seems off. A reviewer reading changes cold can miss things too, so Kwame quotes the finding to Claude and asks for another check.
3. **Leave it.** The problem is real but small or inconsequential. Such items can often be batched into a group of fixes for one future session.